A developer at a translation service is writing a nightly job that walks through every Claude workspace and records its caps, but one workspace never shows up in the inventory. The Rate Limits API's workspace endpoint, `/v1/organizations/workspaces/{workspace_id}/rate_limits`, needs an ID such as `wrkspc_01JwQvzr7rXLA5AGx3HKfFUJ`, and there are two places to get one. The List Workspaces endpoint returns the organization's workspace IDs programmatically, which suits the job. For a one-off check, the IDs also appear under Workspaces in the Claude Console at `platform.claude.com/settings/workspaces`.

If the missing workspace is the default one, the cause is a parameter: List Workspaces includes the default workspace only when the request passes `include_default=true`. The job should add it, then send each returned ID to the rate limits endpoint using Admin API credentials.